If an SSH remote session in Claude Desktop won't start after the user turns on **Worktree**, one possible cause is a hook on the host. From version 18.57950.1, and only with a Linux host, Claude Desktop by default has a host-side hook create the folder in which the session will work, and it doesn't start the session when that hook fails. The hook in question is the host's `WorktreeCreate` hook. There are cases where it isn't run, for example when it comes from the project's `.claude/settings.json`.